**`ending_at` in Get Cost By Dimension**

`ending_at` sets the exclusive end of the date range on the Claude API's beta endpoint `GET /v1/organizations/analytics/cost`. It is required when `time_bucket_width` is set. Otherwise it can be omitted and defaults to the earlier of now and `starting_at` + 31 days. The range may span at most 31 days. When `group_by[]` contains `claude_project_id` or a tag, the maximum span can be lower and `ending_at` can become required.

```
GET /v1/organizations/analytics/cost?starting_at=2026-03-01T00:00:00Z&ending_at=2026-04-01T00:00:00Z
```